**When the admin console has no more answers**

Aiko, an identity engineer at a travel company on Claude Enterprise, has compared her OneLogin settings twice. The email used to create seats looks identical to the one sent at login, and people still can't reach their seats.

This is a case for Anthropic Support. For OneLogin email mismatch problems on Enterprise plans and Console organizations using SCIM provisioning, Aiko sends the organization's domain, the affected person's email, and screenshots of the attribute mappings. Support is the route when:

- SCIM (provisioning) and SSO (single sign-on) attributes appear identical but people still cannot access their seats.
- The email Claude recorded during SCIM provisioning for specific people needs confirming.
- Ghost accounts (wrong-email seats) or rogue free organizations need cleanup.
- People hit an out-of-seats error despite available contracted seats.

Aiko's case is the first, and she also requests the second.